Verification Portal access for accepting the Enterprise Frontier Safeguards (EFS) terms starts in the Claude Console. On Claude Platform on AWS or Claude Models on Google Cloud (Anthropic managed), an admin visits the Grants or Programs page at https://platform.claude.com/settings/grants and clicks **Open Verification Portal**. The admin accepts the terms inside the portal, which is the first step toward offering EFS to customers on either platform.